**I'm writing checks around paused deployments in the Anthropic Terraform provider. Which error types can appear for a failed run?**

On the `anthropic_beta_deployment` resource, the failed run's error is held in `paused_reason.error.error`, which has 14 read-only error types:

- `agent_archived_error`
- `environment_archived_error`
- `environment_not_found_error`
- `file_not_found_error`
- `mcp_egress_blocked_error`
- `memory_store_archived_error`
- `organization_disabled_error`
- `self_hosted_resources_unsupported_error`
- `session_resource_not_found_error`
- `skill_not_found_error`
- `unknown_error`
- `vault_archived_error`
- `vault_not_found_error`
- `workspace_archived_error`

Each type is a nested attribute under that path, for example `paused_reason.error.error.vault_not_found_error`. The provider is in public beta, and Anthropic notes that there may be breaking changes that require updates to your configuration.